**Working with Raiser's Edge NXT data in plain language**

A fundraiser who wants to check a donor's profile, go through past gifts, find an event or write a personalized message to a donor can do each of these by asking Claude in everyday language. Claude's reach into Raiser's Edge NXT is secure, and it extends only as far as the data that the fundraiser's own Blackbaud account is authorized for. The feature that makes this possible is the Blackbaud connector.